A Claude user in an organization with a 28-day session limit may find that their session ends after only seven days. That happens if they also belong to another organization with a 7-day limit. One session covers every organization the user is a member of, which means the most restrictive limit wins. Whenever a user's organizations have different durations for Shortened session length, the setting that caps session lifetime, the shortest one applies.